**`DiagnosticsParam` and `Diagnostics` (Claude Messages API)**

`DiagnosticsParam` is a request-level diagnostics object in the Claude Messages API. It currently carries the id of the previous response, which is used for prompt-cache divergence reporting. A second object, `Diagnostics`, is also request-level and explains why the prompt cache could not fully reuse the prefix of an earlier request. The earlier request is the one named by `diagnostics.previous_message_id`.